A customer-held bucket changes who handles Safety Cases under Enterprise Frontier Safeguards (EFS). The customer who holds their own bucket does the review, and the platform that provides EFS to them can't respond to those Safety Cases. The platform's role as contact doesn't go away, though: its customers still come to it about Safety Cases. The Enterprise Frontier Safeguards FAQ doesn't cover a company that gets EFS through a platform.